How do you undo a location setting that's no longer wanted? The maintainer of a birdwatching log app fixed his species-notes assistant to US processing during early testing. He now wants it to follow the workspace default, and he can't find a dedicated "unpin" call.

In Claude Managed Agents (beta), the pin is `inference_geo` inside the agent's `model` object, and it is changed or removed by updating `model`. A supplied `model` replaces the stored object as a whole, and omitted fields are dropped (`effort` is the one exception, kept when the model `id` is unchanged). Leaving out `inference_geo` therefore clears the pin. In Python:

```python
updated_agent = client.beta.agents.update(
    agent.id,
    version=agent.version,
    model={"id": "claude-opus-5-6"},
)
```

Sending `"inference_geo": "global"` would change the pin instead. The same rule can also bite by accident: an update that sends `model` for any other reason must repeat `inference_geo` if the pin should stay.